A live-event captioning assistant on `claude-sonnet-5-5` often appends two `user` messages back to back. Its developer notices that the Claude API's 400 "The block is bound to a different conversation" names a position like `messages.1.content.0`, yet no thinking block sits at that index in her array. An `input_transformations` entry, which the API returns under the beta header `thinking-binding-controls-2026-08-01` for blocks it drops, points somewhere else.

The two count differently. The error treats a `role: "system"` message, or a second message of the same role in a row, as part of the message before it. Its position can therefore be lower than her array index. The `path` of an `input_transformations` entry counts every message separately.

When removing thinking by hand from such a history, she should delete every `thinking` and `redacted_thinking` block instead of relying on the error's position.